A data engineer named Anjali wrote a loader that treats the Claude API's list of telemetry destinations as a bare JSON array. It fails as soon as it tries to loop over the response body.

The body is an object, not an array. List Telemetry Destinations (`GET /v1/organizations/telemetry_destinations`, a beta organization endpoint) returns two top-level fields. `data` is an array of BetaTelemetryDestination objects, the destinations on the current page, ordered newest first. `next_page` is a string cursor for the next page, or null on the last page. An empty final page would look like this:

```json
{
  "data": [],
  "next_page": null
}
```

Anjali's fix is to iterate over `data`, declare `next_page` as nullable, and pass any non-null `next_page` back in the `page` query parameter to fetch more.